Tier Design, a part of the ELA teacher plan in the `k12-lesson-differentiation` skill, must be ONE `table` block and never three labeled paragraph stacks. Its columns are Below (Group A), At (Group B) and Above (Group C). The first row, Grounded in, names a prerequisite standard for Below, a forward standard for Above and "—" for At. Scaffolds / extension holds fragments of at most 25 words per cell. Conferring move gives one specific prompt per tier, and Worksheet tasks is the final row.